# Pre-approving tools for a skill

A skill author may want certain tools approved in advance for a skill to use. The Agent Skills format expresses this as one string in the `SKILL.md` frontmatter, with tool entries separated by spaces:

```yaml
allowed-tools: Bash(git:*) Bash(jq:*) Read
```

Because this capability is experimental, different agent implementations may support it differently, and an author cannot count on uniform behavior across them. Skills are free to omit it. The optional field that carries the list is `allowed-tools`.